Nothing ever gets condensed in a vineyard harvest-planning chat, however long the season's thread runs. The developer checks the Messages API requests and finds only `model`, `max_tokens` and `messages`.

Threshold compaction, where the API summarizes older context once input tokens reach a set count, is a beta feature and stays off in the Messages API until a request opts in. Opting in takes two additions: the beta header `compact-2026-01-12`, and the `compact_20260112` strategy inside `context_management.edits`. With the Python SDK these are two extra arguments to `client.beta.messages.create`:

```python
betas=["compact-2026-01-12"],
context_management={"edits": [{"type": "compact_20260112"}]},
```

The header is written with hyphens and the edit type with underscores. With no `trigger` given, compaction starts at 150,000 input tokens, so shorter conversations still won't be summarized.